The prefix of a key shows whether it can reach Claude Enterprise chats, files, projects and attachments through the Compliance API. Keys that begin `sk-ant-admin01-` are Admin API keys, and these endpoints refuse them with 403 Forbidden. What works is a key of the form `sk-ant-api01-...` made in claude.ai with `read:compliance_user_data` to fetch content, plus `delete:compliance_user_data` if it will call a delete endpoint. Those two scopes exist only on that key type, the Compliance Access Key.